**Q: I'm forever jumping between my editor, Jira and Confluence. What could I actually get done from Claude Code with the Atlassian Teamwork Graph CLI plugin?**

The plugin's Claude marketplace listing says you can work across your Atlassian ecosystem in natural language without switching tools, all from your coding session. It names five tasks. You can draft Jira issues from a PR (pull request), look up related Confluence docs, and get a summary of your week's work. You can also have it surface risks and dependencies, or link issues to epics. Some of these retrieve information, like the Confluence lookup, and others take action, like linking an issue to its epic. With Atlassian Teamwork Graph CLI, you describe the task in ordinary words.